Financial and tax decisions call for a conversation with a qualified accountant, and every change Claude proposes to a QuickBooks company deserves a check before approval. The reason for both precautions is that Claude can make mistakes. They apply to anyone using Intuit QuickBooks in Claude, the bookkeeping plugin offered in the United States for all Claude plans on web and desktop.